# Troubleshooting: a Claude Code plugin stops loading because of a dependency

A dependent plugin is one that lists other plugins in its `dependencies` array. These entries cover three ways that a dependency keeps such a plugin from loading in Claude Code.

## The error ends `is disabled — enable it or remove the dependency`

You see this during local development after turning off a dependency that you loaded with `--plugin-dir` and haven't installed from its marketplace. The dependent plugin is disabled the next time plugins load. An identifier shaped like `<name>@inline` in the message points to that `--plugin-dir` copy. Enable the copy, or remove the dependency entry.

## The dependency is reported as not installed

Check the command that launched the session. If the dependency exists only as a local copy and its `--plugin-dir` flag was left off, the dependent plugin doesn't load. There are two fixes: restart with the flag, or install the dependency from its marketplace.

```bash
claude --plugin-dir ./my-dependency --plugin-dir ./my-plugin
```

## The installed version fails the version constraint

Look at the dependency's plugin source in `marketplace.json`. Claude Code resolves a version range such as `^2.0` against git tags only when the source is git-backed. With an `npm`, `archive`, or `command` source, a user can end up with a version outside the range. Claude Code still tests the constraint at load time and disables the dependent plugin on a mismatch.

For those three source types, the value tested is the `version` field in the dependency's `plugin.json`. A manifest without that field satisfies no constraint at all, so the dependency needs a `version` before anyone constrains it.